Jelena Kuznetsov teaches a workshop on building tool servers, and three students arrive with different requests. One deploys on a web-standard runtime rather than Express, one must keep an older HTTP deployment that uses sessions, and one wants a single program that shows everything a server can do.

The `examples/` folder of the MCP TypeScript SDK repository (modelcontextprotocol/typescript-sdk) covers all three, with each example a server and client pair that runs. She sends the first student to `hono` and `bearer-auth-web`, which serve on Hono or another web-standard runtime. The second gets `standalone-get` and `sse-polling`, which run sessionful 2025-era HTTP deployments. For the third she opens `todos-server`, a reference server containing every server feature, at `https://github.com/modelcontextprotocol/typescript-sdk/tree/main/examples/todos-server`. Anthropic's mcp-builder skill links each of these from its Node/TypeScript SDK v2 guide.